A new DevOps hire, Tomasz, has been asked to create an access group in the company's Anthropic organization using Terraform, and he wants to know the least he has to write. He also wonders whether the provider will stop him if a colleague already picked the same label.

In the Anthropic Terraform provider (`anthropics/anthropic`, in public beta), the `anthropic_rbac_group` resource has a single required argument: `name`, a String holding the name of the RBAC Group (role-based access control group). This is a complete minimal block, with "Engineering" as a sample name:

```terraform
resource "anthropic_rbac_group" "example_rbac_group" {
  name = "Engineering"
}
```

As for his second question, `name` is not uniqueness-enforced. Nothing in the field guarantees that his chosen name is unused, so Tomasz has to check for duplicates himself if they matter to his team.